# The five methods of `client.files`: a file's life cycle in Ruby

Every operation of the Claude Files API in the Anthropic Ruby SDK starts from one object, `client.files`. The API is no longer in beta, so none of these calls needs a beta header, provided that the SDK is version 1.64.0 or later. The methods can be read as stages in the life of a file.

| Stage | Method | Purpose |
|---|---|---|
| Sending a file | `upload` | Uploads a file and returns an object with an `id` |
| Finding files | `list` | Lists files, with `auto_paging_each` for iteration |
| Inspecting a file | `retrieve_metadata` | Retrieves a file's metadata |
| Fetching output | `download` | Downloads a file that Claude generated |
| Removing a file | `delete` | Deletes a file |

Listing deserves a closer look, because the results can be divided into pages. `client.files.list` supports `auto_paging_each`, an iterator that visits the listed files across page boundaries, so a script that inventories files can use it in place of its own paging loop.

Downloading runs in the opposite direction from uploading. When Claude has generated a file, the application passes that file's ID to `download`, calls `read` on what comes back, and writes the data with `File.binwrite`:

```ruby
def save_generated(client, file_id, path)
  File.binwrite(path, client.files.download(file_id).read)
end

save_generated(client, file_id, "exports/forecast.csv")
```

The caller supplies the third argument on purpose. The save location is a value that the developer should choose, and the downloaded file's own name should not serve as the path.